**Q:** Claude Code tells me that a skill I wanted is "disabled via disableBundledSkills". Is my install broken, or did something switch it off?

**A:** A setting switched it off. `disableBundledSkills` is a Claude Code setting that can disable both skills and workflows, and the message names it as the cause. You see one of two forms, depending on what you tried to use:

- `Skill "<name>" is disabled via disableBundledSkills`
- `Workflow "<name>" is disabled via disableBundledSkills`

The `<name>` part is the skill or workflow that was blocked. Because the message attributes the block to that setting, `disableBundledSkills` is the thing to look at when you want to find out why the skill or workflow won't run.